A plant may run a system whose vendor supplies no MCP server, and someone there may say "our system isn't supported" or ask "can you reach our MES." Other phrasings of the same need are "connect our ERP," "we use SAP," and "set up a connector for this system." In the Claude for Manufacturing plugin, found in the anthropics/claude-plugins-official repository on GitHub, requests like these belong to the skill named `custom-connector`, which exists to get the plugin communicating with such systems.